"Analyze" is the middle stage of the research lifecycle in Anthropic's Claude Science product guide, which states that "Analysis is where most of the toil lives." For this stage, Claude Science runs end-to-end pipelines. The guide attaches three features to those pipelines: kernels that persist, agents that QC (quality-check) their own outputs, and branching for alternative approaches.